The argument list of `client.Messages.Batches.Cancel` in the Claude Go SDK has three entries in a fixed order: the context, the ID of the Message Batch (a group of asynchronous Messages API requests), and an `anthropic.MessageBatchCancelParams` struct. The struct cannot be left off. With no fields to set, it is written as an empty literal.

```go
client.Messages.Batches.Cancel(
    ctx,                                  // context
    batch.ID,                             // batch ID
    anthropic.MessageBatchCancelParams{}, // params, required even when empty
)
```